**Is tool name matching in the web_fetch URL source lists case-sensitive?**

Yes. The Anthropic Terraform provider's `anthropic_beta_bedrock_agent` data source reads a Managed Agents agent on Amazon Bedrock. Under `tools.agent_toolset_20260401.configs.web_fetch.url_sources.client_tool_results`, it has two lists: `only.tools`, for tools whose results contribute URLs that web_fetch may fetch, and `except.tools`, for tools whose results do not. Every entry in either list has a read-only `name` string holding the name of the tool. That name is compared exactly, so upper and lower case letters are different, and a name that differs from the tool's name only in capitalization does not match it.